**A background classifier in place of routine Claude Code prompts**

Claude Code can drop its routine permission prompts and still check actions before they happen. In that arrangement, a classifier working in the background looks at actions such as network requests and shell commands ahead of execution and checks whether they line up with the user's request. The permission mode that behaves this way is called `auto`.